**The scope of `gatewayInternalNetworks`**

`gatewayInternalNetworks`, a Claude Code managed setting available in v2.1.268 or later, affects only a Claude apps gateway (the self-hosted service between Claude Code and a model provider) whose address is inside one of the listed public IPv4 blocks. It changes nothing for other gateways. Sign-in to a gateway on a private address works as before, and sign-in to one on a public address outside every listed block is refused as before.